Accurate statistical sample size calculations for a clinical protocol are the reason two Python libraries must be present: numpy at version 1.24.0 or later for numerical operations, and scipy at version 1.11.0 or later for the statistics. Both are installed from a requirements file:

```bash
pip install -r requirements.txt
```

The skill that declares them is clinical-trial-protocol, found in the anthropics/healthcare repository from Anthropic on GitHub, and it labels these dependencies "Required for Step 2" of its workflow.